Adding a person to a team in Dataverse can be phrased as "Add a teammate to the sales team on the dev environment". Defining a new table can be asked for with "Create a customer feedback table with name, rating, and comment columns", and packaging work with "Pull the schema and pack it into a solution". These administration, schema and solution prompts are among the examples offered for the Microsoft Dataverse plugin in the Claude plugin marketplace.